A date or counter that gets rebuilt into the system prompt on each Claude API request changes content that earlier `thinking` blocks were signed against, so a preserved-thinking model like Claude Haiku 5.5 loses that reasoning or the request fails. Live state in the system prompt has the same effect, as do messages that come back altered after conversion through SDK or domain-model types. No product requirement depends on these changes, and deleting them is the whole remedy. In the severity ranking they are tier 1, labelled accidental.